What the task demands determines the Claude API model. Fast, cost-effective work points to Claude Haiku 5.5, and a need for speed plus intelligence points to Claude Sonnet 5.6. Most other work, even complex agentic coding, falls to the recommended default, Claude Opus 5.6. Paying twice the Claude Opus 5.6 price buys Claude Fable 5.2, meant for the hardest long-running agentic and research tasks. One condition comes with Claude Opus 5.6 and Claude Fable 5.2: 30-day data retention is required unless the organization qualifies for zero data retention (ZDR).